`budget_reached` marks a Claude Managed Agents session that is paused because its budget cap was reached. In that state the session refuses events that would start new work. It accepts only settle events, so called because they resolve work already under way. There are four of them: `user.tool_confirmation`, `user.tool_result`, `user.custom_tool_result` and `user.interrupt`. A `user.message` is not on that list.